**Language coverage for Claude Managed Agents SDKs**

*Last I heard it was Python or TypeScript only. Still true for building on Claude Managed Agents?*

The list is longer: Anthropic SDKs for this beta feature cover Python, TypeScript, Java, Go, C#, Ruby, PHP and Rust.

| Language | Install |
| --- | --- |
| Python | `pip install anthropic` |
| TypeScript | `npm install @anthropic-ai/sdk` |
| Go | `go get github.com/anthropics/anthropic-sdk-go/v2` |
| C# | `dotnet add package Anthropic` |
| Ruby | `bundle add anthropic` |
| Rust | `cargo add anthropic` |
| Java | `com.anthropic:anthropic-java:3.27.0` in Gradle or Maven |

PHP installs with `composer require "anthropic-ai/sdk" "guzzlehttp/guzzle:^7"`. Rust projects also run `cargo add tokio --features macros,rt-multi-thread`.